An open-source maintainer, Anders, hears opposite complaints about his plugin's Claude Code setup command: veterans want it over in seconds, while newcomers want each choice explained. Progressive Disclosure, a best practice in the interactive-commands reference of the plugin-dev command-development skill (anthropics/claude-plugins-official), serves both groups by starting simple and getting detailed only as needed. The slash command opens with one question through AskUserQuestion, the tool for asking the user to choose during execution:

```markdown
Question: "How would you like to set up?"
Header: "Setup type"
Options:
  - Quick (Use recommended defaults)
  - Custom (Configure all options)
  - Guided (Step-by-step with explanations)
```

The reply decides the rest. Quick applies the defaults and asks minimal questions. Custom asks all available configuration questions. Guided asks questions with extra explanation and provides recommendations along the way, which suits Anders's newcomers.